Months ago, someone at a recipe-app company trimmed log noise by asking Anthropic's Compliance API Activity Feed for only a few kinds of entries. Now administrators are recording statements about recommended security settings, and none of them reach the log store, although requests succeed.

Look at the `activity_types[]` parameter on `GET /v1/compliance/activities`. These statements are attestations, and changes to them arrive as Security posture activities. A filter that omits `org_security_control_attestation_updated` keeps them away from the integration. Include that type in the filter, or read the whole feed unfiltered. This request reads only these activities:

```bash
curl --fail-with-body -sS -G \
  "https://api.anthropic.com/v1/compliance/activities" \
  -H "x-api-key: $ANTHROPIC_COMPLIANCE_ACCESS_KEY" \
  -H "anthropic-version: 2026-10-21" \
  --data-urlencode "activity_types[]=org_security_control_attestation_updated" \
  --data-urlencode "order=asc" \
  --data-urlencode "limit=5000"
```

The Compliance Access Key must cover the organization and have the `read:compliance_activities` or `read:org_audit` scope. An empty `data` array is valid: the feed holds only changes made since it began recording these activities for the organization.